A ticket in a freight-forwarding team's backlog reads: "Use Claude Fable 5.2 on Foundry, condense old quotes, keep recent reasoning." The developer who picks it up has to ask which Foundry hosting option is meant, because the answer decides whether the plan works.

The ticket describes compaction and preserved thinking, in which the API summarizes earlier messages and thinking blocks in the turns kept afterward can stay valid. On Microsoft Foundry (hosted on Azure), it is in beta through the Messages API for only Claude Opus 5.5, Claude Sonnet 5.6, Claude Sonnet 5.5 and Claude Haiku 5.5. Microsoft Foundry (hosted on Anthropic) supports nine models, adding Claude Fable 5.2, Claude Fable 5.1, Claude Mythos 5.2, Claude Mythos 5.1 and Claude Opus 5.6.

An Azure-hosted deployment therefore needs one of its four models in place of Claude Fable 5.2. Both options require the `compact-2026-09-04` beta header.